After a host reboot, an operator wonders whether his record of agent network use must start from scratch, and where one session's entries end up on disk.

In the openshell-policy quickstart (anthropics/claude-quickstarts), that record is built by `agentpolicy collect-audit`. The command follows the OpenShell gateway's `WatchSandbox` stream for every sandbox labelled `app=openshell-policy` and keeps the allowed decisions. It tags each one, in the OCSF event's `unmapped` object, with the Claude Managed Agents session and the profile, meaning the kind of agent. Then it appends them here:

```
state/ocsf/<profile>/<session>-gateway.jsonl
```

The collector saves a resume cursor for each stream, so a restarted collector continues where it stopped. If the gateway cannot resume from the saved cursor, for example because the gateway restarted too, the collector records an `audit_gap`.